About $200 versus around $20,000, and roughly 15 minutes versus a month: Anthropic's customer case study uses these figures to contrast two ways of getting a comparable website. The larger price and longer timeline describe what a traditional agency might charge and how long it would take to deliver. The smaller ones describe generating the site on Rocket, an Indian platform that builds websites from a single prompt using Claude.